When a US school district wants one acceptance of terms to cover all its educators, an authorized administrator can create a Claude Enterprise organization at no charge. The district agrees once to the K-12 terms and the data processing agreement (DPA), and staff get in with district single sign-on. A single school can do the same. An educator who signs up alone instead verifies using a school email and agrees to the K-12 terms personally. These are the two ways to get Claude for Teachers.